An application built on Claude can remain exposed to unforeseen user behavior even after its prompt has been patched for one or two corner cases. Such fixes address situations the developer considered, while users regularly do things outside that set. This is the limit of the approach of testing a prompt a few times and tweaking it: better than a single test, yet not a safeguard against the unexpected.